Over two years, a bicycle parts comparison site has collected 110 trusted shop addresses, and three of them are spelled with umlauts. Its developer plans to paste the whole collection into a new shopping agent on Claude Managed Agents so that the agent searches those shops only.

The right field is `allowed_domains` on the `web_search` entry of the agent toolset, which limits the tool to the listed hosts. The collection breaks two Managed Agents rules, though. Each `allowed_domains` or `blocked_domains` list for `web_search` or `web_fetch` is capped at 64 domains, so 110 shops will not fit in one list. Every domain must also be ASCII, which excludes the umlaut spellings.

Both rules are differences from the Messages API, which accepts Unicode entries while recommending against them. On Managed Agents, which is in Beta and requires the `managed-agents-2026-04-01` header, he has to select at most 64 ASCII domains.